**Q: I've spent an hour rewriting my workflow YAML because of an authentication error from the Claude Code GitHub Action. What's the efficient way to debug this?**

Set the YAML aside and test the credential first. Use the same API key or OAuth token locally with `claude` and confirm that it's valid. If it fails on your machine too, the credential is the problem and workflow edits won't help. Once it works locally, move on to debugging the workflow.

For setups that route inference through Amazon Bedrock, Google Cloud's Agent Platform, or Microsoft Foundry, the action authenticates through OIDC identity federation rather than a Claude API key. Those providers have their own troubleshooting section in the guide "Use Claude Code GitHub Actions with cloud providers".